An IT helpdesk agent built on the Claude API started small. A year later, every request opens with sixty tool definitions and pages of procedures for password resets, laptop setup and printer faults. Most tickets need a sliver of that material, and the developer wants to keep adding capabilities without the opening block growing to match.

Two features address this, one for each half of the bulk. Tool search handles tool schemas: Claude searches the tool set and loads only the relevant definitions. Skills handle instructions: each skill is a folder with a `SKILL.md` file, whose description is in context by default and whose full text Claude reads when a task requires it.

Both keep the fixed context small and bring in detail on demand. For the helpdesk, the sixty definitions go behind tool search and each procedure becomes a skill.